A technician opens the `.mcp.json` file of the Claude for Manufacturing plugin expecting entries for the company's ERP and its Microsoft tools. Only the CAD program is there, and it points to a local address. He suspects a broken install.

This is the intended layout. Microsoft 365, Oracle NetSuite and Infor M3 are connectors that the user enables in Claude's connector settings, so the plugin declares none of them. The addresses for NetSuite and M3 are specific to each account; for M3, the Infor administrator supplies the server address.

Autodesk Fusion is the one system declared in `.mcp.json`. Its address is local because Fusion's MCP server runs inside the desktop app on the user's machine rather than in the cloud. Fusion still needs one action in its desktop preferences before it will connect.